# Worked example: adding memory tools to a starter agent on Amazon Bedrock

A developer uses the Claude Managed Agents beta on Amazon Bedrock and wants an agent that asks before deleting anything from memory. Anthropic's example body for `POST /anthropic/v1/agents` is the starting point. It lists one toolset, `agent_toolset_20260401`, and the developer appends a second entry for memory:

```json
{
  "execution_identity": {
    "role_arn": "arn:aws:iam::111122223333:role/ExampleAgentRole",
    "type": "aws_role"
  },
  "model": "us.anthropic.claude-sonnet-5-5",
  "name": "My First Agent",
  "description": "A general-purpose starter agent.",
  "metadata": {"foo": "bar"},
  "skills": [{"path": "/workspace/skills", "type": "sandbox_path"}],
  "system": "<system prompt>",
  "tools": [
    {"type": "agent_toolset_20260401"},
    {
      "type": "memory_toolset_20261030",
      "configs": [
        {"name": "memory_delete", "enabled": true, "permission_policy": {"type": "always_ask"}}
      ]
    }
  ]
}
```

`memory_delete` is one of four tools that write, alongside `memory_write`, `memory_str_replace` and `memory_append`. The other three, `memory_list`, `memory_read` and `memory_search`, read. Memory tools are offered only in a session with a `memory_store` resource, and the writing tools need a store attached `read_write`.

In the returned agent, the memory toolset's `configs` array holds this entry, where `type` repeats `name`:

```json
{
  "type": "memory_delete",
  "name": "memory_delete",
  "enabled": true,
  "permission_policy": {"type": "always_ask"}
}
```

A returned `permission_policy` is one of three policies: always-allow, always-ask or auto. Next to `configs` sits `default_config`, the resolved default configuration, which defaults to `enabled` true and `always_allow`.

The new agent reports `"version": 1`. Should the developer later send an update that changes the agent, this int32 counter increments. The `updated_at` date-time states when the version being viewed was written.